**Q: Active vs. Not approved on a Sign in with Claude app: who can log in under each?**

Those are the two results of Anthropic's review of a published OAuth app in the Sign in with Claude beta. **Active** means that any Claude user can sign in. **Not approved** means that only the people on the app's **Test users** list can, as in testing. To ask for another review after **Not approved**, contact Anthropic support.

One caveat on reading the status in the Claude Console: an app limited to your organization under **Who can link** also reads **Active** without any review, but nobody outside the organization can sign in to it.